An authorization check, an input validator and an audit logger attached to one agent event cannot count on finishing one after another. Any of the three may complete first, so none should rely on work done by the others. This follows from how the Claude Agent SDK executes hooks, the callbacks you register for events like `PreToolUse`: when the event fires, all matching hooks run in parallel.